**How to handle a streaming refusal with the Anthropic Python SDK**

A streaming refusal is a Claude Messages API response that a safety classifier stopped while it was being generated. Handling one takes three steps: read the stop reason once the stream has ended, swap the partial text for a message to the user, and take the declined turn out of the conversation history.

```python
client = anthropic.Anthropic()
messages: list[anthropic.types.MessageParam] = [
    {"role": "user", "content": "How do I prevent buffer overflows in C?"}
]

with client.messages.stream(
    model="claude-opus-5-6",
    max_tokens=1024,
    messages=messages,
) as stream:
    for text in stream.text_stream:
        print(text, end="", flush=True)
    response = stream.get_final_message()

if response.stop_reason == "refusal":
    messages.pop()
    print("\n[This response was stopped. Try rephrasing your message.]")
else:
    messages.append({"role": "assistant", "content": response.content})
```

The loop over `stream.text_stream` prints text as it arrives from `claude-opus-5-6`. Next, `stream.get_final_message()` returns the completed message, whose `stop_reason` decides the branch. A normal reply is appended to `messages` as an assistant turn. A refused reply is never appended, and `messages.pop()` drops the user turn that was declined.

Removing that turn matters for what comes next. For as long as a declined turn is part of the history, further requests to the same model go on being refused.

The notice in the code is a fixed string written by the application. The API does report refusal details in `stop_details`, but both `category` and `explanation` may come back as `null`, so your code needs wording of its own to display.